**Web search, web fetch and code tools without a beta label**

The web search tool and the web fetch tool are available on Claude Models on Google Cloud (Anthropic managed), and each one supports dynamic filtering. Web domain restrictions are supported alongside them. For code and files, the same offering has the code execution tool, the bash tool and the text editor tool. Not one of these is marked beta. The offering is the Claude API as run by Anthropic and reached through a Google Cloud project; each tool's Availability section names the models that support it.